During code review at an esports tournament platform, a one-line diff appears: the `channel_id` in the Terraform block for Claude's spring-season Slack channel now points at the summer-season channel. The author calls it reuse.

The reviewer should reject it. In Anthropic's Terraform provider, the `slack` attribute of an `anthropic_beta_claude_tag_slack_channel` resource shouldn't be changed to another channel. Doing so is a channel replacement. With deletion protection off (`deletion_protection = false` on the resource), it removes the first channel from Claude Tag and deletes that channel's sessions and memory, with no way to undo it.

The summer channel gets its own resource. To keep the spring channel in Claude Tag while no longer managing it, its block can be replaced:

```hcl
removed {
  from = anthropic_beta_claude_tag_slack_channel.spring

  lifecycle {
    destroy = false
  }
}
```

These resources use the Claude Tag API, a beta for Claude Enterprise organizations only.